A sales operations analyst runs extraction across account notes and finds the same customer contact listed under a nickname in one file and a formal name in another. She suspects a bug. The Claude Cookbook guide "Knowledge graph construction with Claude" shows the same effect in its own Python run: after `claude-haiku-5-5` extracted entities from six Apollo-related summaries one document at a time, the PERSON list contained both "Buzz Aldrin" and "Edwin Aldrin". One real-world entity appearing under different surface forms is the entity resolution problem. A graph built straight from such raw output splits one concept across disconnected nodes. The guide's next stage fixes it by asking `claude-sonnet-5-5` to cluster the names of each entity type into canonical nodes, using the extracted descriptions as context.